Around the office of a catering company, everyone says "stage 3" for deals in which a quote has gone out. Lindiwe, the events sales coordinator, is about to type that phrase in a question to Claude Tag, which is Claude added to her team's channel as @Claude and connected to their customer relationship management (CRM) system.

The better wording is whatever the CRM itself uses. Claude Tag matches the stage and field names of the connected CRM, so requests should contain those same names. Her CRM calls stage 3 "Proposal", so Lindiwe writes "Proposal": "@Claude list the deals at Proposal." The same rule applies to fields. When she asks about one, she uses the name that it has in the CRM.